**Code review: the tool loop of a Claude API agent**

The agent under review runs tools that Claude requests in `tool_use` blocks and returns the output in `tool_result` blocks. Four findings follow.

**1. Results are split across turns.** The loop sends each `tool_result` in its own user message. Message history formatted this way is the likely reason Claude calls tools one after another where parallel calls would be better. Gather the results and send them together in one user message.

**2. A note precedes the results, and some results are missing.** The loop puts a text block at the start of the user message and skips tools that failed. Either habit produces `tool_use ids were found without tool_result blocks immediately after`. Every `tool_use` block in the assistant response needs its own `tool_result`, and those blocks go ahead of any text.

**3. `disable_parallel_tool_use` arrives too late.** The author reports that the setting is ignored, but the code adds it only on the follow-up request. It has to be present on the request that returns `tool_use`. A later request cannot affect calls already made.

**4. Trailing text blocks a waiting server tool.** A server tool is still waiting to run when its `server_tool_use` or `mcp_tool_use` block has no result block. After a response whose `stop_reason` was `tool_use`, content placed behind the `tool_result` blocks keeps that tool from running and yields `was found without a corresponding ... block`. So moving the note from finding 2 to the end is not enough in this case. The message must hold only `tool_result` blocks, one per client `tool_use` block.